**Skills settings in the Claude Desktop migration to Claude Enterprise**

The skills settings are what allow skills, and plugins that users uploaded themselves, to migrate when Claude Desktop moves from a cloud provider to Claude Enterprise. Until the administrator turns these settings on, neither kind of item comes over. Some skills are excluded even then: skills with plugin components, skills with an unreadable header, and skills larger than about 10 MB or containing more than about 200 files.